A site reliability engineer supports teams whose infrastructure differs: one runs a Kubernetes cluster, one lives on AWS, and two use hosted observability vendors. Each asks where Claude Code should send its usage data.

The destination is set with `OTEL_EXPORTER_OTLP_ENDPOINT`, the address to which Claude Code exports OpenTelemetry metrics. Kashyap Coimbatore Murali's Claude Code ROI guide lists common endpoints:

- Local development: `http://localhost:4317`
- Kubernetes: `http://otel-collector.monitoring.svc.cluster.local:4317`
- AWS: the team's Application Load Balancer endpoint
- DataDog: `https://otlp.datadoghq.com`
- Honeycomb: `https://api.honeycomb.io:443`

For AWS the guide gives no fixed URL, so that team supplies its own load balancer address. The guide's example configuration uses the local one:

```bash
export OTEL_EXPORTER_OTLP_ENDPOINT=http://localhost:4317
```

Where authentication is required, the guide also sets `OTEL_EXPORTER_OTLP_HEADERS`.